Auto mode reduces friction for low-cost reversible work like file edits, research and planning, but paid AI generation fits neither description. A plan summary listing Type / Model / Duration / Cost / Script therefore has to precede the bash invocation for any video generation and can never follow it. Normal mode means waiting for an explicit "go"; auto mode means proceeding with the plan visible above the bash call so the user can kill the task. This credit-spending gate is a rule of the `quickdesign` skill for Claude.